When a scheduled deployment in Claude Managed Agents (beta) tries to start a session and is rejected, the deployment run that records the attempt shows `session_id: null`. The reason is stored beside it. A rate limit on session creation appears as `session_rate_limited_error`, an archived environment as `environment_archived_error`, and `agent_archived_error` is another possible value; these are examples rather than a complete list. The value sits in `error.type`, and accompanying text such as "environment `env_01abc` is archived" sits in `error.message`.